**Q: In Python, which condition should gate parsing of Claude's structured JSON? I currently just check that `content` isn't empty.**

Gate on `stop_reason == "end_turn"`. Non-empty content can still be cut-short JSON, for example at `schema_enforcement_failed`, which models later than Claude 5.5 can return when output misses the schema.

```python
import json
import anthropic

client = anthropic.Anthropic()

response = client.messages.create(
    model="claude-opus-5-6",
    max_tokens=1024,
    messages=[{"role": "user", "content": "Extract the city: Ana is moving to Lisbon."}],
    output_config={
        "format": {
            "type": "json_schema",
            "schema": {
                "type": "object",
                "properties": {"city": {"type": "string"}},
                "required": ["city"],
                "additionalProperties": False,
            },
        }
    },
)

if response.stop_reason == "end_turn":
    texts = [block.text for block in response.content if block.type == "text"]
    print(json.loads(texts[-1])["city"])
else:
    print(f"No usable output: {response.stop_reason}")
```

The first branch runs `json.loads` on the last `text` block. Every other stop reason lands in `else`, which treats the response as unusable and reports why it ended.